**Access to the unified Claude experience varies by account**

The unified Claude experience, in which chat and Claude Cowork share one conversation, is not determined by plan alone. Even accounts on the same plan can differ in whether they have it. On Enterprise plans, access can also depend on the user's role. An account whose message box shows both **Chat** and **Cowork** options hasn't been enabled yet.